**`fullscreen`-only views can stop running**

Declaring `availableDisplayModes: ["fullscreen"]` with no `inline` in the MCP Apps SDK `App` constructor puts an MCP App view (a rendered instance of the app's UI) behind a card in the Claude conversation. Behind that card, the view can stop running. This can happen, for example, when the user hasn't seen the view yet, or after the view requests `inline`. The next time the view loads, it starts from the app's HTML.